The agent's declarations and the worker's tool listing have to cover the same ground when a Claude Managed Agents (beta) self-hosted worker serves a Model Context Protocol (MCP) server's tools as custom tools, which are tools run by your own code. If the server splits its tools across several pages, the agent needs all of them declared, and the worker has to read the identical set. This is the rule for MCP servers that paginate their tool list.